**Full tool list for the PointOne connector?**

The PointOne connector, which gives Claude access to a signed-in user's workspace on the PointOne timekeeping and billing-compliance platform for law firms, provides 16 tools. In alphabetical order they are:

```
create_time_entries
delete_time_entry
get_active_timer
get_compliance_results
get_time_summary
get_user_info
list_codes
list_compliance_results
list_time_entries
list_timekeepers
release_time_entries
search_clients_matters
search_rules
start_timer
stop_timer
update_time_entry
```

Going by their names, the tools cover time entries, timers, compliance results, time summaries, codes, rules, timekeepers, user information, and client and matter search. Any action taken with them stays subject to the user's permissions, firm settings, ownership restrictions and ethical walls.